The `/alts-brief` skill in Anthropic's Claude for Financial Advisors plugin records a difference between two of the alternative-investment platforms it reads. According to the skill, Addepar returns a fund's name, strategy and vintage, whereas iCapital may return none of them. When those details are missing, the skill tells Claude not to infer them. Claude is to take them from the advisor, from an uploaded statement, or from a document in the firm's document store.